**My hook used to pick up our gateway URL automatically from the Enterprise Admin Console connection. After a Claude Code update it's gone. Is this a bug?**

It's a version difference. Claude Code versions before 2.1.336 give your gateway's address to hooks, MCP servers, and credential helpers. From 2.1.336 on, while a developer is signed in to your console-managed organization, these programs don't receive it. They also don't receive any base URL that isn't your cloud provider's own service address. What they see is the address that the computer's managed settings or the developer set, or no address at all.

When a program needs the address, put it in the `env` of the managed settings yourself. For a gateway, an example is setting it as `ANTHROPIC_BASE_URL`.